**An unreadable repository still yields a report**

Error handling built around HTTP failures will not catch broken marketplace content in the Claude Enterprise Plugins API. Whether `marketplace.json` is malformed, a plugin would be skipped, or the repository or archive is entirely unreadable, the validation request succeeds and returns `valid: false`. Code therefore has to inspect the body, as this Python SDK example does:

```python
client = anthropic.Anthropic()

report = client.organization.plugin_marketplaces.validate_repository(
    repository_url="https://github.com/example-org/claude-plugins",
)
if not report.valid:
    print("marketplace content has problems")
```

The body, which also lists plugin warnings, is a `plugin_marketplace_validation_report`, shared by `validate_repository` and `validate_archive`.